Sorting a pile of feedback comments by sentiment fits asynchronous processing through the Claude Message Batches API, which runs at 50% of standard prices. In Python, every comment gets its own request with one user message, produced by inserting the comment into a short prompt. Claude Haiku 5.5 handles the labeling at low effort with a 1024-token limit, and the settings sit in the `params` of a `Request`.

```python
text = "Terrible customer service, never again."

request = Request(
    custom_id="classify-1",
    params=MessageCreateParamsNonStreaming(
        model="claude-haiku-5-5",
        max_tokens=1024,
        output_config={"effort": "low"},
        messages=[{"role": "user", "content": f"Classify as positive/negative/neutral (one word): {text}"}]
    )
)
```